An energy utility's IT team plans a weekly reminder bot that nudges only those employees whose Claude work carries no cost code. Until now, the reminder has gone to the whole company because nobody could tell who the usage belonged to.

The Usage and Cost Analytics API can produce the list. Begin with the request that groups cost by `tags.claude_apps[cost_code]` and make two changes. Group by `actor` in place of the tag, so the rows show who has the usage. Then add a `claude_apps` filter with an empty value, which selects usage that has no tag value. In a URL, the filter reads:

```
tags[claude_apps][cost_code][]=
```

The bot's wording should stay gentle, since some cost has no tag value even for a member who tags everything. These chat and session tag reports are in beta for eligible Claude Enterprise organizations.